**Q: How does a TRES Finance rollup rule decide which sub-transactions it picks up?**

According to the tres-rollup-review skill in the TRES Finance plugin for Claude Code, a rule claims sub-transactions that match all of its conditions, mirroring the engine's `query_sub_transactions`. The core conditions are the wallet (`belongsTo_In: [internal_account_id]`), the asset key (`asset_In: [asset_id]`), `platform` and `balanceFactor`, which carries the direction. Sub-transactions that are already rolled up (`excludeRollups`) are excluded, as are derived, locked or synced ones. The `fees` setting controls whether GAS/FEE sub-transactions count.

A rule can be narrowed further with optional fields: `method_ids`, `min_amount`/`max_amount`, `subtx_type`, `sender_identifier`/`recipient_identifier` and `original_sender_prefix`/`original_recipient_prefix`.